**Can I just run `ant apply .` from `self-hosted-sandboxes/` in claude-quickstarts to set up the webhook demo?**

Don't. The webhook-demo README in anthropics/claude-quickstarts warns you to run it from `managed-agents/self-hosted-sandboxes/webhook-demo/` and not from the parent directory. `ant apply` walks the directory it is given, so from `self-hosted-sandboxes/` it would pick up more than the webhook demo's agent and environment. It would also create the agents and environments declared by `docker/`, `docker-memory/`, `archil/` and `openshell/`. There is a second cost: `claude-lock.json` would be left in the parent directory, and the demos below it would then record their IDs there, where their own `start.sh` scripts do not look.